The Anthropic Go SDK's cloud platform support changed in three releases in April and May 2026. Version 1.35.0 (2026-04-10) added the Vertex EU region. Version 1.36.0 (2026-04-14) made the Bedrock Mantle client use the auth header. Version 1.42.0 (2026-05-11) added an AWS client for Claude Platform on AWS.